**Q: As an admin, I assumed I could roll back anyone's plugin or change who it's shared with. Does that hold for members' personal plugins in Claude Enterprise?**

It doesn't. A plugin whose `owner.type` is `user` lives in one member's personal marketplace, and the Plugins API gives you limited control over it.

You can read its details and download its files. You can also delete it, provided its marketplace source is `manual`.

Uploading a version or choosing the served version (the one members get) returns `403`, which rules out a rollback. The plugin's shares determine who can use it, and `GET /v1/organizations/plugins/{plugin_id}/shares` only reads them. The owning member alone manages the shares and picks the served version, in claude.ai.